A 3D-printing troubleshooter picks the history to summarize by counting tokens and slicing wherever the count runs out. Sometimes the cut lands between two consecutive `user` messages, such as a description of stringing and a follow-up about nozzle temperature.

On-demand compaction on the Claude API (beta `compact-2026-09-04`, field `"compaction": {"type": "summarize"}`) needs a different boundary. Its `messages` must be exactly those of a request that was already sent.

There are two reasons. The turns that are kept must directly follow the summarized messages. Also, the first kept message must not be one that the API would merge into the last summarized message, which happens when it has the same role or is a `role: "system"` message. The token-count slice can break the second condition.

Recording the message list of each outgoing request solves it: the troubleshooter picks one recorded list and sends it unchanged for summarizing.